**Half our user base probably isn't EFS-eligible. Can a locked-down Claude feature still reach them?**

Yes, if the feature is non-promptable and you offer Enterprise Frontier Safeguards (EFS) on Claude Platform. Non-promptable means your product reliably limits the instructions to Claude, the output, or both, so the product determines what Claude can be used for. Such an offering can serve all of its end customers (your own customers).

One group still has to be eligible: end customers who store their own safety data and review their own Safety Cases.

This answer is specific to EFS on Claude Platform. For EFS on a cloud platform, including Claude Platform on AWS, begin with the requirements for each kind of offering instead.